Claude Tag read-only mode is turned on by an organization owner. It stops people from turning Claude on by hand in Slack, and it stops most manual changes between runs of a sync from version control. It doesn't block requests to the Claude Tag API, which is in beta and available to Claude Enterprise organizations only.